**Can I use the Revealed connector without signing up? And whose accounts does it see?**

No, you cannot use it without signing up, because a Revealed account is required for the Revealed connector for Claude. Adding it from the Claude marketplace does not replace having that account. As for visibility, access is scoped to your own Revealed workspace and your own account book. When you ask Claude to pull a buying-group map, change signals, or recommended actions from Revealed, the connector draws on that workspace and that book of accounts, and its access ends there. Within that scope the connector is read-only and never writes back to Revealed.